**Q: We're rolling out the unified Claude experience. If people create Cowork scheduled tasks there, do I need a different Compliance API call to see the runs?**

You don't. The remote session list returns cloud runs of Cowork scheduled tasks, and tasks created in the unified Claude experience are included. Keep using your Claude Enterprise Compliance Access Key with the `read:compliance_user_data` scope.

The usual limits carry over. A user who adds, for example, a repository, a GitHub event trigger, or an API trigger in the scheduled task form creates a Claude Code cloud scheduled task instead, and most runs of those are not returned. Also, deleting a task deletes the sessions that its runs started, with no recovery through the Compliance API.